**Where the bypass permission mode can be set**

Three routes remain for starting Claude Code in the permission-bypassing mode from version 2.1.257 on: user settings, managed settings, and the `--permission-mode` flag. Placing it in `.claude/settings.json` or `.claude/settings.local.json` has no effect, just as `"auto"` has none in those files. The entry that these two files now ignore is `defaultMode: "bypassPermissions"`.